**Finding wrongly typed Claude Desktop policy values on Windows**

To spot configuration keys written in the wrong registry type, check Claude Desktop's log or open `managed-config.txt` in the diagnostic report. Each warns about keys stored as `REG_QWORD`, `REG_MULTI_SZ`, or `REG_BINARY`, which should be rewritten in a type that the app reads. Another type causes a different problem: just one such value under `HKLM` turns off user policy while contributing no configuration. That type, which administrators should avoid, is `REG_EXPAND_SZ`.